**When one Claude response asks for more than one tool**

If the calls it needs do not depend on each other, `claude-opus-5-6` might request them all in the same Claude API response. Code that reads only the first request leaves the others unprocessed. The loop that executes tools therefore scans the whole `response.content` array and acts on each block whose type is `"tool_use"`. This behavior is known as parallel tool calls. The Python SDK lines below contrast the two ways of reading a `response`.

```python
# Takes only the first call
tool_use = next(block for block in response.content if block.type == "tool_use")

# Visits every call
for block in response.content:
    if block.type == "tool_use":
        print(block.id, block.name, block.input)
```